**Q: Last time I tried `user_profiles` on the Google Cloud client in the Anthropic Ruby SDK, it raised `NotImplementedError`. So user profiles just aren't supported there, right?**

That was true of older releases, but it changed. Version 2.3.0 of the Anthropic Ruby SDK (2026-10-23) added user profiles to the Google Cloud client, and the client sends them to the organization endpoint. Before that release, `user_profiles` calls raised `NotImplementedError`, which matches what you saw.

The organization endpoint itself was added earlier, in version 1.81.0 (2026-10-20), when the Google Cloud client also switched to the v1 endpoints. Upgrade to 2.3.0 or later to make `user_profiles` calls on that client.